**Continuing from `pause_turn`**

`pause_turn` is a `stop_reason` that a Claude Messages API response can have together with a `server_tool_use` or `mcp_tool_use` block that has no result. To continue, send the response back in `messages` and put no `user` message after it. The API runs the server tool call or MCP connector call when it gets that request. In a conversation with async tools, where slow custom tool calls are completed by a late result, any late result that is ready goes out after the next response that isn't paused.